`date` and `organization_id` place a Claude Code Analytics API record in time and tie it to an organization. The `date` field is a UTC timestamp in RFC 3339 format, which differs from the plain YYYY-MM-DD form used by the `starting_at` request parameter. The `organization_id` field holds the organization's UUID. Both fields appear at the top level of each record, as in this excerpt:

```json
"date": "2025-09-08T00:00:00Z",
"organization_id": "dc9f6c26-b22c-4831-8d01-0446bada88f1"
```